Finding out who ranks for a given keyword, together with metrics at the level of individual pages and an estimated distribution of clicks, is a task that can be done from Claude with a marketplace plugin. The listing for that plugin, Ubersuggest, names the feature SERP (search engine results page) analysis. A tool called `estimate_serp_clicks` appears in the Ubersuggest tool list.